Showing your login page with a cancel option, while still holding Claude's saved authorization request, is how a connector responds to one specific result of signing in with Claude (beta). The person stays on your site at that point. Should they choose cancel, the browser goes to the `redirect_uri` from Claude's request, carrying Claude's `state` and `error=access_denied`. The result that triggers this handling is an `access_denied` response to the sign-in request that your server sent to `auth.claude.com`.